Not every available version of the Claude API's web search tool filters its results with code. Versions dated `_20260209` or later include dynamic filtering, where Claude 4.6 and later models, Fable and Mythos included, run code over search results before those results enter the context window, improving accuracy and token efficiency. A developer can still declare the previous version, which comes without that step. Its type string is `web_search_20250305`, declared in the request like this:

```json
{
  "tools": [
    { "type": "web_search_20250305", "name": "web_search" }
  ]
}
```